The README for the Modal self-hosted sandbox demo in Anthropic's claude-quickstarts repository carries a warning about cost and trust. Anyone who can create a session in your workspace with the self-hosted environment's `environment_id` gets a Sandbox on your Modal bill. The README sums this up in one line: "The environment is the unit of trust." The demo starts a Modal Sandbox for each managed-agent session claimed from that environment's work queue.